Whether or not a teacher appears to use the Illustrative Mathematics curriculum, a math lesson plan moves through the same five phases in the same order: Launch, Explore, Discuss, Synthesize and Exit Ticket. Claude is also asked to avoid overloading the lesson and to make the timing realistic, both for the whole period and for each of its parts. This shared problem-based structure comes from `references/math.md`, the file that the `k12-lesson-plan-creation` skill in Claude for Teachers loads for math.